Which saves more time, turning the model's thinking down or telling it the clock is running? The question comes from a developer whose garden-center app researches plant diseases and must answer quickly.

For a single Claude Opus 5.5 agent on the Claude API, Anthropic found that lowering effort from `medium` to `low` saved more time and cost than adding a time-matters sentence plus an elapsed-time clock such as `[elapsed 252s]`. It also lost more score. Compared with `medium`, `low` effort gave these results:

| Benchmark | Score change | Time on the typical task |
| --- | --- | --- |
| DRACO (deep research) | 13.3 points lower | 84% less |
| HLE (expert questions with exact answers) | 3.4 points lower | 30% less |
| Physics set (research-level problems) | 14.0 points lower | 47% less |

The garden-center app's open-ended research resembles DRACO most, where `low` effort brought the largest speedup and a double-digit score drop.